Learning which specific bugs `/code-review` overlooked, and the reason for each miss, is a matter of asking Claude in Claude Code. The scores alone are aggregates over many pull requests. Questions can reach back to previous runs too, since results are stored beside the test set of past pull requests. This is how you get detail out of an eval built with `/eval-builder`, a command in public beta.